# Briefing: Claude in Arabic, Hindi, Bengali, Swahili and Yoruba

A team building an agricultural advice service for South Asia, the Middle East and Africa can start from Anthropic's multilingual benchmark, provided it knows how the numbers were made.

**Method.** Claude Fable 5.2, Claude Opus 5.6, Claude Sonnet 5.6 and Claude Haiku 5.5 were scored zero-shot (no example answers supplied) on Global-MMLU, which extends the MMLU test set to 42 languages. The published table lists English and 14 more. Adaptive thinking at the `max` effort level was used throughout. Unanswered questions and those blocked by safety classifiers were dropped, never more than 1.7 percent for a given score.

**Scores by model,** each as a percentage of that model's English result:

- **Claude Fable 5.2:** Arabic 99.6%, Hindi 99.4%, Bengali 99.2%, Swahili 99.2%, Yoruba 98.5%.
- **Claude Opus 5.6:** Arabic 99.2%, Hindi 99.2%, Bengali 98.8%, Swahili 98.4%, Yoruba 97.2%.
- **Claude Sonnet 5.6:** Arabic 98.7%, Hindi 98.8%, Bengali 98.0%, Swahili 97.7%, Yoruba 95.0%.
- **Claude Haiku 5.5:** Arabic 96.6%, Hindi 96.6%, Bengali 95.4%, Swahili 94.0%, Yoruba 87.0%.

Each bullet supports comparisons among its own languages only. The figures do not rank the models, and gaps below roughly 1 percentage point are measurement noise.

**What follows for the service.** Yoruba is the lowest entry in the whole table for all four models. The general pattern is that Claude is particularly strong in widely spoken languages and keeps meaningful capability in those with fewer digital resources. If farmers also write in languages the table omits, Claude may well handle them, since it processes most world languages that use standard Unicode characters. The team should run its own tests in each language it plans to serve.